Who operates the Claude models and handles conversation data when Claude Desktop on 3P (third-party) runs through Microsoft Foundry? Anthropic does, acting as an independent processor for Microsoft, and Anthropic's data use terms govern that use of Claude. This answer stays the same across both hosting options in Microsoft Foundry. The choice between them is made at the point of configuring the model deployment, and the options are named Hosted on Azure and Hosted on Anthropic.